**Where the code runs in Claude Science**

A physicist asks Claude Science to fit a model to a small table, and the answer arrives although she never set up a machine for it. Her next job involves simulation output on the department's cluster, and she wonders where the first analysis ran and whether she can pick another place.

In Claude Science, Claude runs code in the cloud by default, which is why the first request needed no machine of hers. Claude can also run code on the user's own compute. That means her computer, or a server, lab machine, or cluster that she connects.

For the simulation job she connects the cluster, and code can then use the files where they are. The chat still saves what Claude reads or copies from that machine, what the code prints, and figures and previews of new files.